Finance work and Excel work are two of the areas covered by the skills that Pendo hands out to its staff. Some of those skills were taken from the public library and some are custom, according to Chief AI Officer Zain Lakhani. He brought them up when Anthropic asked how Pendo uses Claude internally, apart from its Novus product. Lakhani's name for the collection was "an in-house package of skills that we distribute to employees."